# Worked example: onboarding a team in a Claude Console organization

A platform engineer runs a Claude Console organization, the kind used for building with the Claude API. A new search team is joining, and the engineer wants a script that handles the administrative side and later reports what the organization spends.

**Step 1: get the credential.** Managing a Claude organization from code starts with a credential, and the API for the task comes second. In a Claude Console organization, Console Admin API keys manage the whole organization, and only admins create them. The engineer asks an admin for one.

**Step 2: list the jobs and match each to an API.**

- *The team's workspace.* A workspace is where a request to Claude runs, and one that is added can have its own members and its own spend and rate limits. Workspaces are managed with the Admin API.
- *The team's people.* Members of a Claude Console organization also fall under the Admin API.
- *The team's keys.* Developer API keys, which call Claude in one workspace or several, are the third thing the Admin API manages in a Claude Console organization.
- *The spending report.* Token usage and cost come from the Usage and Cost Analytics API.

The script ends up with two parts: an Admin API part for members, workspaces, and Developer API keys, and a reporting part built on the Usage and Cost Analytics API.

Later the company adds a Claude Enterprise organization for staff who use claude.ai, and the finance team wants token usage and cost for it too. The engineer's choice of reporting API stays the same, because the Usage and Cost Analytics API serves either kind of organization.